**Why Bypass permissions is missing from a cloud session**

Looking for Bypass permissions after starting a Claude Code session in the cloud turns up nothing, because that prompt-skipping mode is unavailable there, and using a self-hosted environment doesn't change this. What remains to choose from is Plan, which proposes an approach before working, Auto, which runs without routine prompts under a background classifier, and Accept edits. Those three are the supported permission modes for cloud sessions.